**Checking before we add Pathmode: am I right that its tool list has nothing for evidence or for verifying an implementation?**

That is mistaken, because the Pathmode plugin lists tools for both. Pathmode is the Claude marketplace plugin that connects AI agents such as Claude Code and Cursor to a product team's Intent Layer. Its evidence tools are these three:

```
query_evidence
create_evidence
link_evidence
```

Three more tools relate to implementation:

```
log_implementation_note
record_implementation_finding
verify_implementation
```

So the list includes a tool named for verification, `verify_implementation`, along with separate tools named for implementation notes and for implementation findings. All six appear by name on Pathmode's marketplace page.